`/brand-voice:generate-guidelines` and `/brand-voice:enforce-voice` are two commands in Tribe AI's Brand Voice plugin for Claude Cowork, and they are linked through a local file. After generation, the first command's guidelines are saved locally, at `.claude/brand-voice-guidelines.md` in the user's working folder, so that `/brand-voice:enforce-voice` can automatically find them in future sessions.